**Glossary entry: invoiced billing (Claude Platform Linked billing)**

*Definition.* An organization is on invoiced billing when two things are true: Anthropic sends it invoices for its API usage, and it buys no prepaid credits.

*Where the term matters.* Linked billing lets customers link their organizations to a developer's app, so that the app's requests can be billed to them. It belongs to Claude Platform OAuth, a Beta Service whose endpoints, parameters and behavior can change and which might not be suitable for production use. Within Linked billing, invoiced organizations get a shorter route to a live app.

*Whose billing counts.* The payment arrangement that matters is that of the organization that owns the app. How that organization pays Anthropic for API usage determines whether its app goes to review.

*What the term removes.* On the standard route, Anthropic reviews an app before customers in general can link to it. For an invoiced owner, that review is absent at both points where it could occur. Anthropic doesn't examine the app at publication, and it doesn't examine edits made after the app is live.

*What the term leaves in place.* A new app from an invoiced organization has the status **Testing**, like any other. Until it is published, the approval page accepts only people on the app's **Test users** list, and each of them has to set a spend cap, the monthly limit on what the app can bill that customer, of $50 USD or less.

*Correct usage.* "Anthropic invoices us and we don't buy credits, so our app will skip review."

*Incorrect usage.* "We're invoiced, so our testers can link without a cap." The special handling begins only after the testing phase.